**Preserved thinking models, by family**

Models with preserved thinking run the prefix check, which tests whether `system`, `tools`, and earlier messages still match what they were when Claude produced a thinking block that a request sends back. The check runs on the Claude API and on some cloud platforms. Grouped by family, these models are:

- Fable: Claude Fable 5.2 and Claude Fable 5.1
- Mythos: Claude Mythos 5.2 and Claude Mythos 5.1
- Opus: Claude Opus 5.6 and Claude Opus 5.5
- Sonnet: Claude Sonnet 5.6 and Claude Sonnet 5.5
- Haiku: Claude Haiku 5.5